**Code reference: the minimal router in the Zoom plugin's `zoom-general` skill**

The `zoom-general` skill, part of the partner-built Zoom plugin in Anthropic's knowledge-work-plugins repository, routes a complex developer query in four steps: detect product signals, choose one primary skill, add secondary skills for auth, events or deployment edges, and put one short clarifying question to the user only if two routes match with similar confidence. Its minimal TypeScript implementation covers detection, selection and chaining.

```ts
const hasAny = (q: string, words: string[]) => words.some((w) => q.includes(w));

function detectSignals(rawQuery: string) {
  const q = rawQuery.toLowerCase();
  return {
    meetingCustomUi: hasAny(q, ['zoom meeting', 'custom ui', 'component view', 'embed meeting']),
    customVideo: hasAny(q, ['video sdk', 'custom video session', 'peer-video-state-change']),
    restApi: hasAny(q, ['rest api', '/v2/', 'create meeting', 'list users', 's2s oauth']),
    webhooks: hasAny(q, ['webhook', 'x-zm-signature', 'event subscription', 'crc']),
    oauth: hasAny(q, ['oauth', 'pkce', 'token refresh', 'account_credentials']),
    mcp: hasAny(q, ['zoom mcp', 'agentic retrieval', 'tools/list', 'semantic meeting search']),
  };
}

function pickPrimarySkill(s: ReturnType<typeof detectSignals>): SkillId {
  if (s.meetingCustomUi) return 'zoom-meeting-sdk-web-component-view';
  if (s.mcp) return 'zoom-mcp';
  if (s.restApi) return 'zoom-rest-api';
  if (s.customVideo) return 'zoom-video-sdk';
  return 'zoom-general';
}

function buildChain(primary: SkillId, s: ReturnType<typeof detectSignals>): SkillId[] {
  const chain = [primary];
  if (s.oauth && !chain.includes('zoom-oauth')) chain.push('zoom-oauth');
  if (s.webhooks && !chain.includes('zoom-webhooks')) chain.push('zoom-webhooks');
  return chain;
}
```

`SkillId` is a union type of the seven skill names that appear in this code. `detectSignals` lowercases the query and sets six flags by looking for keyword substrings. Four of those flags can decide the primary skill, and `pickPrimarySkill` checks them in a fixed order: custom meeting UI, MCP, REST, then custom video. When none is set, the function returns `zoom-general`. The OAuth and webhook flags never select a primary skill in this code. `buildChain` uses them instead, appending `zoom-oauth` and then `zoom-webhooks` when their signals are present and the skill is not already in the chain.